Gareth, a project coordinator, keeps dozens of browser tabs and several large apps open on his Windows laptop. Before his company installs Claude Desktop on third-party (3P), he runs the readiness check, a small standalone program that confirms whether a device can run Claude's virtual machine. It warns him that too little memory is free.

Claude Desktop runs that virtual machine on the device for tasks, in which Claude works with files and tools. On Windows, memory and the page file together should have at least 4 GB free when the virtual machine starts, and the readiness check warns when less is free. The two are counted together, so Gareth has two remedies: he can close other apps, or the size of the Windows page file can be increased.